A nonprofit is reorganizing its helplines, and its volunteer technologist must attach new numbers to a Zoom Phone shared line group, drop one old number now, and clear every number from another group later. She looks up the permissions in the Zoom plugin for Claude, whose granular scopes reference (`skills/oauth/references/granular-scopes.md`, in anthropics/knowledge-work-plugins) maps Zoom API endpoints to OAuth scopes.

Under Shared Line Group, "Assign phone numbers" uses `phone:write:shared_line_group_number:admin` or `phone:write:shared_line_group_number:master`. "Unassign a phone number" and "Unassign all phone numbers" share one scope: `phone:delete:shared_line_group_number:admin` or `phone:delete:shared_line_group_number:master`. The delete scope she requests for removing the single number is the same one listed for emptying the other group. The SMS Campaign group also has an endpoint titled "Unassign a phone number", but it uses `phone:delete:sms_campaign_number:admin` or `:master`.